**An async approval check in TypeScript**

Waiting on a person's answer suits an async function, and the Claude TypeScript SDK's computer toolset (beta) accepts one that resolves to a boolean. Hand it to your driver's constructor as `confirm`; the Python equivalent is `MyDesktop(display, confirm=confirm)`. Its argument exposes the tool name as `member` and the call's input as `input`, and has the type `BetaComputerConfirmContext`, found in Python under `anthropic.tools.computer`. Here `MyDesktop` is your driver class, `display` your desktop wrapper and `askUser` your prompt.

```typescript
import type { BetaComputerConfirmContext } from "@anthropic-ai/sdk/helpers/beta/toolsets";

async function confirm(ctx: BetaComputerConfirmContext): Promise<boolean> {
  return askUser(`Allow the "${ctx.member}" tool?`);
}

const desktop = new MyDesktop(display, { confirm });
```